**Q: Does `claude plugin eval` only work on the folder I'm in? I'd like to test an installed plugin, or just one case.**

The current directory is only the default. The optional `target` argument of Claude Code's `claude plugin eval` command (v2.1.269 or later), which runs a plugin's eval cases, accepts these forms:

* A plugin directory
* A single `prompt.md` or `case.yaml` file
* An installed plugin, written as `name` or `name@marketplace`
* `name@skills-dir`
* `name@inline`, for a plugin folder that you load with `--plugin-dir`

The `name@inline` form is newer and needs Claude Code v2.1.349 or later. To evaluate an installed plugin named `formatter`, for example:

```bash
claude plugin eval formatter@my-marketplace
```